**Renaming a registered bucket in the Claude API**

Giving a new name to External Storage in the Claude API, or clearing the name it has, is allowed whatever status the storage is in. The term External Storage refers to a bucket in the organization's own cloud account that has been registered with the API. Either change is made with a `POST` to `/v1/organizations/external_storage/{external_storage_id}`. This call sits among the beta Organization endpoints and is named Update External Storage.